**Automated mitigation is out of scope**

A team that wants automatic fixes applied to production will not find them in Anthropic's oncall-kit, which advises building such mitigation separately under an accountable human identity. The kit's agent produces four kinds of output: messages, log entries, proposed pull requests and pages. It leaves the state of monitored systems untouched, and no allowlist exists to configure. Claude states this contract to the team once, as the read-only guarantee block of the `oncall-setup` skill's Interview phase.